Tomás wrote a recipe-costing app for restaurants, delivered as an MCP App through a remote connector. He figured the tool that opens its home screen was only for humans to click, so he set a visibility list on it that left out `model`. The app then never showed up on Claude's **Artifacts** page.

A tool marked as a global entry point, the mark that lets people open an MCP App from that page, still has to be callable by Claude. The field to check is `_meta.ui.visibility` in the server's `tools/list` result. Tomás can either remove the field or make sure it contains `model`. Claude won't report the problem with an error, so after the fix he should click **Refresh tools list** in his connector's three-dot menu and look at the page again.